**Retrospective: the afternoon spent in the wrong organization**

*Goal.* Turn on Enterprise Frontier Safeguards (EFS), a beta feature, for one team's traffic on Claude Models on Google Cloud (Anthropic managed).

*What happened.* Our Organization Admin followed a Claude Console link while his browser was signed in to a different Anthropic organization, and such links open in whichever organization the browser is signed in to. He noticed when **Settings** > **Organization** had no **Google Cloud project number** row, which usually signals another organization.

*Correct entry.* Go to Claude Platform in the Google Cloud console, select the project, select **Anthropic managed**, and click **Open Claude Console** before following any link. Then confirm that **Google Cloud project number** shows the project's number. The project ID is the wrong value to compare.

*Second delay.* The team's traffic ran in the Default Workspace, which can't use EFS. EFS covers every request to every model in a workspace where it's on, so we created a separate workspace for this traffic alone. An organization with Legacy Zero Data Retention (ZDR) also needs a new workspace: it selects the **Enterprise Frontier Safeguards** card during creation, because the Claude Console won't allow that card on an existing **Legacy ZDR** workspace.

*What was already in place.* We had `roles/claude.admin` on the project and EFS access, which we had reviewed first because getting it can change settings irreversibly. Customer-managed keys were on for the organization, as required for using our own key.

*Finish.* The cloud admin ran the setup file from the Claude Console, creating the Google Cloud Storage bucket and a key and giving Anthropic access. The Organization Admin connected the bucket, enabled EFS and attached the key, and Safety Cases went to our reviewers.